**Directory and `uv` desktop extensions in the Claude Desktop migration**

Two kinds of desktop extensions are skipped when Claude Desktop migrates from a cloud provider to Claude Enterprise: those installed from the extension directory, and those whose `manifest.json` has `"type": "uv"` under `server`.

```json
{ "server": { "type": "uv" } }
```

An extension of that type downloads its Python packages with the uv tool at install time. Users can add either kind again in **Settings > Desktop app > Extensions** if the organization's extension policy allows it. Re-adding an extension that came from a `.mcpb` file requires that file.